**Allow access to the MCP connector: location, default and delay**

**Allow access to the MCP connector** is an organization setting that governs use of Claude's beta MCP connector, the feature that links requests to remote Model Context Protocol servers. An organization admin finds it in the Claude Console at https://platform.claude.com/settings/capabilities, the **Capabilities** page, and can switch it off there. Its default state is on. After a change, up to an hour can pass before the new state applies. Only three platforms offer it: the Claude API, Claude Platform on AWS, and Claude Models on Google Cloud (Anthropic managed).